**Handling a missing config file in a slash command**

A Claude Code slash command that takes a configuration file as its first argument can confirm the file is there before using it. This inline bash line prints one of two markers:

```markdown
!`test -f $1 && echo "EXISTS" || echo "MISSING"`
```

When the file is present, the command processes it through the file reference `@$1`. When it is absent, Claude is told to explain where to place the config file, show the expected format and provide an example configuration. The plugin-dev plugin's command-development skill presents this under the name file existence checks.